Once Claude has said what data it needs, something has to call the external API or query the database. In the four-step tool use flow that work belongs to the developer's server and not to Claude: the server runs the code that fetches the requested information. This stage, which comes between Claude's tool request and its final response, is named data retrieval.